**After I approve a custom tool call in Managed Agents, can I run it straight away?**

*Rust client. The permission is `Ask`, my check passes, I send Allow. Next line executes the tool, right?*

Not yet. In Claude Managed Agents (beta), send the `user_tool_confirmation`, then store the allowed call by ID. Execute it once the server echoes a `UserToolConfirmation` event whose `tool_use_id` matches and whose `result` is `Allow`.

```rust
use anthropic::types::beta::sessions::events::{
    BetaManagedAgentsAgentEvaluatedPermission as Permission,
    BetaManagedAgentsStreamSessionEvents as Event,
    BetaManagedAgentsUserToolConfirmationResult as Decision,
};

let mut approved = std::collections::HashMap::new();
while let Some(event) = stream.try_next().await? {
    match event {
        Event::AgentCustomToolUse(call) if call.evaluated_permission == Some(Permission::Ask) => {
            let allowed = approve(&call.name, &call.input);
            confirm(&call.id, allowed).await?;
            if allowed {
                approved.insert(call.id.clone(), call);
            }
        }
        Event::UserToolConfirmation(echo) => {
            if let (Some(call), Decision::Allow) = (approved.remove(&echo.tool_use_id), echo.result) {
                run(&call.id, &call.name, &call.input).await?;
            }
        }
        _ => {}
    }
}
```

`approve`, `confirm` and `run` are your helpers: they decide, send the confirmation, and execute the tool and send its result.